Browser-based use of the Claude API SDK had two parts in the release of August 22, 2024. Anthropic supplied one part by returning CORS headers in the Claude API's responses. The developer supplied the other by turning the feature on when instantiating the SDK, with this option and value:

```
dangerouslyAllowBrowser: true
```

The option to remember for browser support is therefore `dangerouslyAllowBrowser`.